A support operations lead at an online retailer is writing a Terraform output for her team. If a model choice or reply behavior for Claude in Slack is traced to a single channel, she wants the output to say which channel.

The `anthropic_beta_claude_tag_slack_workspace` data source in the Anthropic Terraform provider, a public beta, has a field for that. Its `sources` attribute names the settings level each value comes from. Both `sources.model.slack_channel` and `sources.reply_mode.slack_channel` hold a read-only String called `slack_channel_id`, the channel's identifier, which starts with `slch_`.

```hcl
data "anthropic_beta_claude_tag_slack_workspace" "support" {
  find_one_by = {
    slack_workspace_id = "T0123ABCD"
  }
  include_inherited = true
}

output "reply_mode_channel" {
  value = data.anthropic_beta_claude_tag_slack_workspace.support.sources.reply_mode.slack_channel
}
```

Pointing the output at `sources.model.slack_channel` gives the same shape for the model. Because the field is read-only, she can report it but cannot set it.